`org:admin` names the scope that your access token must have for customer-owned storage setup through the Claude Platform Admin API. A second condition comes with it: the account that the token belongs to must have the admin role. Neither condition depends on the client. cURL, the `ant` CLI and the Anthropic SDKs for Python, TypeScript, C#, Go, Java, PHP, Ruby and Rust all use this same credential on every setup request for a Google Cloud Storage bucket. Customer-owned storage is a part of Enterprise Frontier Safeguards, which is in beta.